**Shift+Enter submits and notifications vanish inside tmux**

Two symptoms appear by default when Claude Code is run inside tmux. Pressing Shift+Enter sends the prompt rather than adding a line break, and the outer terminal receives no desktop notifications. Both are addressed by four lines of tmux configuration, placed in `~/.tmux.conf` and loaded into the running server with `tmux source-file ~/.tmux.conf`:

```bash
set -g allow-passthrough on
set -g focus-events on
set -s extended-keys on
set -as terminal-features 'xterm*:extkeys'
```

Notifications then need a Claude Code restart, and Shift+Enter needs a detach and reattach before that restart. The `allow-passthrough` option is absent before tmux 3.3.